Every night a script at an insurance firm runs `claude -p` to summarize failed tests. Once, the machine's sign-in lapsed without anyone noticing, so Farid, who looks after the job, keeps a calendar reminder based on a guessed date.

The machine uses an Enterprise Admin Console sign-in, and Claude Code now reports when that kind of sign-in is about to end. Version 2.1.347 (December 14, 2026) added a warning in the last 7 days before it expires. The warning appears in three places: at startup, on stderr (the error output stream) in `claude -p`, and as a date in this command:

```
claude auth status
```

Farid should make sure that his nightly job keeps stderr in its logs, since a job that discards that stream would hide the warning. The date from `claude auth status` can replace his guess.